**Review runs** is a per-repository setting in Claude Code Review that decides how many reviews a pull request gets. It has three values. **Once after PR creation** runs a review when the pull request is opened, reopened, or marked ready for review. **After every push** runs a review on each push, so cost is multiplied by the number of pushes. **Manual (@claude review)** runs no reviews when a pull request is opened or pushed to. Comment commands, drafts, and pull requests from forks adjust these counts.